The architecture in "Building a SaaS App with Zoom OAuth Integration", a guide in the partner-built Zoom plugin of Anthropic's knowledge-work-plugins repository, is a chain of four parts with a database attached. The flow begins in the user's browser and goes to the SaaS app. From the app it continues to Zoom OAuth and then to the Zoom APIs. The database connects to the SaaS app, and it is where the app keeps each user's tokens.